Zoom Realtime Media Streams (RTMS) gives an app real-time access to live data from Zoom. According to the `zoom-rtms` skill in the partner-built Zoom plugin for Claude, five kinds of data are available: audio, video, transcript, chat, and screen share. They can come from four Zoom products, namely meetings, webinars, Video SDK sessions, and Zoom Contact Center Voice.